**Reference card: drain spellings in Python, TypeScript and Go**

When a webhook wakes a self-hosted worker for Claude Managed Agents, the worker empties its environment's queue with a work poller and gives every claimed item to an item handler. The values are the same in all three SDKs, while the names differ.

| Purpose | Python | TypeScript | Go |
|---|---|---|---|
| Non-blocking poll | `block_ms=None` | `blockMs: null` | `BlockMs: param.Null[int64]()` |
| Re-claim items leased to a dead worker | `reclaim_older_than_ms=2000` | `reclaimOlderThanMs: 2000` | `ReclaimOlderThanMs: param.NewOpt[int64](2000)` |
| End at an empty queue | `drain=True` | `drain: true` | `Drain: true` |
| No stop signal from the poller | `auto_stop=False` | `autoStop: false` | `AutoStop: param.NewOpt(false)` |
| Forward the secret | `work_secret=work.secret` | `workSecret: work.secret` | `WorkSecret: item.Secret` |
| Background execution | `asyncio.create_task` | detached promise | goroutine off `context.Background()` |

The secret row must never be skipped: the worker mounts memory stores with that value, and sessions that have them fail at claim time without it. The last row exists because a session run exceeds the webhook delivery timeout, which rules out awaiting the drain in the HTTP handler.

TypeScript mirrors Python with camelCase option objects. It verifies through `client.beta.webhooks.unwrap(body, {headers})`, drains through `client.beta.environments.work.poller({environmentId, environmentKey, ...})`, and runs items through `handleItem({workId, environmentId, sessionId, environmentKey, workSecret: work.secret})`.

Go has no `RunOne` convenience. `environments.NewWorkPoller(ctx, client, environments.WorkPollerOptions{...})` takes `EnvironmentID`, `EnvironmentKey` and the four poller fields above. Each `poller.Next()` item then goes to `worker.HandleItem` with `environments.HandleItemOptions`, which carries `WorkID: item.ID`, `EnvironmentID: item.EnvironmentID`, `SessionID: item.Data.ID`, `EnvironmentKey` and the secret.